During an on-call shift, a site reliability engineer has only a terminal open. He has the ID of an MCP tunnel from a colleague's message and wants a quick look at its record without installing a library or writing a program.

A single curl command against the Get Tunnel endpoint of the Claude API's Tunnels API is enough. He sets `TUNNEL_ID` to the tunnel's ID (`tnl_...`) and `ANTHROPIC_API_KEY` to his API key, then runs:

```bash
curl https://api.anthropic.com/v1/tunnels/$TUNNEL_ID \
    -H 'anthropic-version: 2026-10-21' \
    -H 'anthropic-beta: mcp-tunnels-2026-06-22' \
    -H "Authorization: Bearer $ANTHROPIC_API_KEY"
```

The API key travels as a Bearer token in the `Authorization` header, and the double quotes on that line let the shell expand the variable. The `anthropic-beta` line is required. When he adds the command to the team's runbook, he notes that the Tunnels API is in research preview and may change without a deprecation period.